Seasonal contractors at a retail chain use Claude for quick questions, and Hana, an Owner of the Enterprise organization, wants them left out when everyone else gets the combined chat-and-tasks experience.

The tool is a custom role, and the order matters. Before enabling Chat and Cowork unified (the new unified Claude experience) for the organization, Hana moves the contractors to a custom role with Chat and Cowork unified turned off. She has to check this on a new role, since new roles begin with All capabilities, which includes the feature.

Next she turns on the organization setting. A list opens with every eligible role already selected, meaning roles with both Chat and code execution, so she clears the contractor role before confirming.

If her organization is instead still on by default, eligible roles get the feature on December 8, 2026, even ones she turned off.